The base address of an app's backend can be placed in the `.env` file of a Zoom Video SDK project, pointing at the environment where the app is deployed. Doing so is optional. In the Video SDK reference of the Zoom plugin from the anthropics/knowledge-work-plugins repository, the key for this base URL is `VIDEO_SDK_BASE_URL`.